Before her first meeting with a new cohort, a startup mentor named Ingrid wants a short list of what goes wrong when people build a first product with AI coding tools.

Anthropic's Founder's Playbook for AI-native startups lists four challenges at the minimum viable product (MVP) stage:

1. Agentic technical debt, which compounds when specs and architectural constraints are not written where the AI can read them.
2. Falling for false product-market fit, or mistaking impressive early numbers for market need.
3. Zero-friction scope creep, where nearly free building invites one more feature.
4. Being "insecure by inexperience," which means rushing to market without understanding fundamental security principles.

The playbook calls speed and judgment the founder's prime directives at this stage. The four challenges all concern building the right thing, the right way, fast enough to matter, without cutting corners that cost more later.